**'Required' versus 'recommended' in the Ruby streaming error**

A streaming error message that reads 'recommended' points to an Anthropic Ruby SDK older than 1.4.0, because that release of 2025-08-05 switched the wording to 'required'. The change followed two other streaming releases: helpers for streaming shipped on 2025-07-18 in 1.2.0, and a beta stream implementation with a fine-grained tool streaming example shipped on 2025-07-28 in 1.3.0.